A crossword-clue generator offers setters a dropdown of Claude models, old and new. Its TypeScript backend sends one fixed reasoning allowance to all of them, and the maintainer wonders whether that single setting suits every choice.

It does not. The Claude API's `thinking` parameter, which configures the model's reasoning, has two shapes. Claude Fable, Mythos 5/5.1/5.2, Opus 4.6 and later, and Sonnet 4.6 and later use adaptive thinking. Older models use the enabled form with a token budget, `thinking: {type: "enabled", budget_tokens: N}`.

```typescript
const stream = client.messages.stream({
  model: "claude-opus-5-6",
  max_tokens: 64000,
  thinking: { type: "adaptive" },
  messages: [{ role: "user", content: "Write a cryptic clue for LANTERN" }],
});
```

The backend should pick the shape from the selected model. A wrong pick can fail outright: Claude Opus 5.6, Claude Sonnet 5.6 and Claude Opus 5.5 answer `budget_tokens` with a 400 error.